Data kept in a bucket in your own cloud account, the arrangement called customer-owned storage, has no entry on Claude Platform in the record of access by Anthropic personnel. For data within its coverage, that record shows when people at Anthropic accessed it, and you get it through the Compliance API. The feature is named Access Transparency, and it applies only to the data that it covers.